Variant v1 of the "as-tool" example run, part of the support-desk example in the GitHub repository anthropics/single-agent-loop-kit, made exactly one change to the support-desk application. It called the `diagnostics` subagent as a tool named `diagnose_device`, and that tool returns a structured result that is checked before being passed on. The change corresponds to step 4 of the single-agent-loop skill. The run took place on 2026-10-09, and its files are kept under `examples/support-desk/example-run/as-tool/`.